Which part of a request counts as its "beginning" when stored prompt text is reused? The author of a warehouse robot dispatcher asks this because her request lists the conversation first and the tool definitions last. Prompt caching on the Claude Messages API creates cache prefixes in a set order: `tools`, then `system`, then `messages`. A prefix is the stretch of prompt from the start up to a block marked with `cache_control`.

The order is a hierarchy in which each level builds on the ones before it. A breakpoint in `system` therefore covers the dispatcher's tool definitions plus the system text up to that block, and a breakpoint in `messages` covers tools, system and the earlier conversation. Editing a tool definition changes the prefix for breakpoints in `system` and `messages`, while a new message leaves the `tools` and `system` prefixes as they were.